Keeping spend on Claude Code predictable is the purpose behind an admin control that Anthropic announced on its changelog at claude.com. According to that announcement, admins can now put a cap on Claude Code's effort level. The control is a new setting, and its name is `maxEffortLevel`.